With 120 days left on a certificate authority (CA) that you supplied together with its key, a Claude Enterprise MCP tunnel has under 30 days in which to complete its move to a new CA. The reason is the rule for supplied CAs and keys: replacement has to be done more than 90 days before the CA expires. Tunnels whose CA came from setup, or that were given only a server certificate, can finish any time before the expiry date itself.